What Delete project does in the Compliance API (Claude Enterprise only) depends on the kind of claude.ai project it targets. A classic project (`is_coordinated: false`) bundles chats, and the call is refused with 409 for as long as any chat is attached. A project in the new projects experience (`is_coordinated: true`) is one ongoing conversation, and the call deletes it together with its remote sessions, its attachments and the memory Claude keeps for it. Some content can still be left behind in that second case. The endpoint requires the `delete:compliance_user_data` scope, and a successful delete is permanent.